To trim spending, a product-description writer for an online furniture shop lowers its output cap on follow-up requests. Picking up an unfinished turn now fails with a 400 and the code `resumption_request_changed`.

In Resumable Messages (Claude Platform beta, header `resumption-2026-10-08`), this `invalid_request_error` code, found in `error.details.error_code`, has two kinds of cause. One is a `max_tokens` value that is too low. The other is a difference from what the resumption token allows in a field, a beta header, the user profile or a block. Even reordered keys can be treated as a difference.

The token itself remains the one to use. The developer raises `max_tokens`, checks the rest of the request for changes, and resends with the same token.